Learning principles from a sample rather than cloning it is how Claude is asked to treat `examples/comps_example.xlsx`, a sample comparable company analysis. Exact reproduction of format or metrics is off limits, as are copying the layout without regard to context and using the same visual style for every audience. What Claude should take away is how sections flow, how much rigor is expected, and habits like clear headers, transparent formulas and audit trails. The guidance belongs to comps-analysis, a skill in Anthropic's anthropics/financial-services repository.